The Bun migration from Zig to Rust, run by Jarred Sumner with Claude Code, consumed 5.9 billion uncached input tokens and 690 million output tokens. Anthropic's July 16, 2026 code migration article puts that at around $165,000 at API pricing. The same article gives a figure for Mike Krieger's Python-to-TypeScript port as well: its main portion used 27 million tokens.